At a veterinary clinic chain, a Go service provisions a scheduling agent for each new location. Someone wrapped `client.Beta.Agents.New()` in a loop that repeats on any error, and one clinic now has two agents after a dropped connection.

That loop overrides a safeguard in the Anthropic Go SDK. Create methods with restricted retries, such as this beta method, retry only on a 429 response or when the SDK could not connect. Every other error comes straight back to the caller, even when the response carries the header `x-should-retry: true`, which most SDK methods would obey.

The caution exists because the outcome is unknown. After a server error, or after a connection that dropped or timed out once the request was sent, the Claude API might already have created the resource. The service should check whether the clinic's agent exists and call the method again only if it is missing.